`schedule.upcoming_runs_at` is an array on a Claude Managed Agents (beta) deployment object that lists the next fire times of the scheduled deployment. Reading it confirms that the cron expression and timezone parse as intended. For `0 20 * * 5` in `America/New_York`, it can look like this:

```json
"upcoming_runs_at": ["2026-05-09T00:00:00Z", "2026-05-16T00:00:00Z", "2026-05-23T00:00:00Z"]
```

The timestamps reflect the exact configured schedule. Actual execution is jittered by up to 15% of the interval between runs, with a floor of 5 seconds and a cap of 9 minutes.